**`methods`: accepted values and defaults in Claude Tag**

`methods` (`Methods` in C# and Go, `http_methods` in Ruby) sits inside the `match` object of a domain entry in a Claude Tag Bundle. It takes seven values: `GET`, `HEAD`, `POST`, `PUT`, `PATCH`, `DELETE` and `OPTIONS`. If a new entry omits it, the default depends on the entry's kind. An allow entry receives `GET`, `HEAD` and `OPTIONS`, and a block entry receives every method. A value of `null` matches every method. The Claude Tag API is in beta for Claude Enterprise organizations only.